**Measuring the baseline for the support-desk as-tool run**

Zero harness errors were recorded when the baseline of the support-desk as-tool example run, in Anthropic's single-agent-loop-kit repository, was measured on 2026-10-09. The code was at commit 0610370, and each task ran twice:

```
python3 evals/run_eval.py --variant baseline --reps 2
```

The baseline and all later variants shared a single pinned model rather than changing models between runs. That model was read from `KIT_MODEL`, and its value was `claude-opus-5`.